An office manager at a thirty-person architecture firm has become the default contact for everything involving staff. She helps with hiring, welcomes new starters, chases review forms, and answers questions about pay and leave. She wants one tool for Claude that covers that whole spread of work.

The Human Resources plugin, listed in the Claude marketplace on claude.com, is aimed at this range of tasks. Its listing describes it as streamlining people operations and names five areas: recruiting, onboarding, performance reviews, compensation analysis and policy guidance. The listing also says that it helps a user maintain compliance and keep a team running smoothly.

To get it, she opens the plugin's page at claude.com/marketplace/plugins/human-resources and uses the "Add to Claude" button, which opens in a new tab.